**Q: One of our uploaded PDFs lists our labor rate and describes what we can machine. How does Claude for Manufacturing treat that during onboarding?**

The `onboarding` skill handles the two differently. For plant vocabulary or capability, a single document isn't enough: Claude needs two consistent sources, or it asks you. So the description of what you can machine won't be accepted from that one PDF alone. The labor rate follows Step 10, the step that captures commercial rates. It appears once, only in the internal rates section of the approval draft, with the file name given as its source. It is written only if you say yes.